**Q: I typed a prompt in Claude for Word and watched our OpenTelemetry collector, but the prompt didn't arrive while Claude was working. Is something broken?**

That timing is expected. In the Claude for M365 audit trail, the prompt sits on `agent.query`, the root span of the turn's trace. There is one `agent.query` span per user turn, its SpanKind is `INTERNAL`, and it is sent only when the turn ends: Claude finishes, the user presses Stop, an error ends the turn, or the user starts a new chat.

If the task pane closes or reloads first, the add-in ends the open spans with an error status and tries to send them. That delivery is best effort, and some Office apps close the task pane without notifying the add-in, in which case nothing is sent.